**Reference card: tool runner loop methods in the Python and TypeScript SDKs**

The beta tool runner for the Claude API normally appends each turn's assistant message and tool results for you. This card shows what each method does when called inside the loop.

| Task | Python | TypeScript |
|---|---|---|
| Signal that you manage history | `append_messages()` | `pushMessages()` or `setMessagesParams()` |
| Change request parameters | `set_messages_params()` | `setMessagesParams()` |
| Automatic append after a parameter change | Still happens | Skipped |
| Run the turn's tool calls | `generate_tool_call_response()` | `generateToolResponse()` |

**The names match, but the behavior doesn't.** This Python line raises the token budget, and the runner goes on appending the assistant message and tool result:

```python
runner.set_messages_params(lambda params: {**params, "max_tokens": 2048})
```

The TypeScript counterpart marks state as modified, so the assistant message and tool result of that iteration are dropped.

**The drop is useful for retries.** When `message.stop_reason === "max_tokens"`, read the present budget from `runner.params`, which exposes the current request parameters, and resend the same turn with more room:

```typescript
const MAX_TOKEN_CEILING = 8192;
const current = runner.params.max_tokens;
const doubled = Math.min(current * 2, MAX_TOKEN_CEILING);
runner.setMessagesParams((params) => ({ ...params, max_tokens: doubled }));
```

The truncated message never joins the history. Before these lines, `break` if `current` has already reached the ceiling, and make no state change on other turns.

**Guard the method that runs tools.** `generate_tool_call_response()` lets you inspect or compute a tool result. Both it and `generateToolResponse()` execute the calls even after a `schema_enforcement_failed` stop, which models later than Claude 5.5 can report for output that doesn't match your schema. Call either one only when the stop reason is `tool_use`.